Knowing the subject is not the problem for a nurse educator who has to teach ward staff a revised patient handover procedure. He is unsure what to tell an assistant so that a usable course comes out, and what happens after he asks.

The Articulate plugin for Claude, which connects Claude to Articulate for building interactive training, follows a set order. First he describes the training he is creating, covering four things:

- the topic, here patient handovers
- the goals, such as consistent handovers between shifts
- who it is for, meaning ward nurses
- how in-depth it should be

An outline is then created for him in Articulate. He opens that outline and reviews it there. After the review, he generates the full content for the interactive training. The outline step comes before the full content, so he sees the course plan first.